While drafting a test plan for an electronics-datasheet question-answering tool, an engineer reserves one run for learning how good answers could get if price were ignored. The rest of the plan searches a grid of Claude model tiers and effort levels for the cheapest passing combination. He is unsure which configuration the reserved run should use and how to list it.

This run is the quality probe, and it has two candidates. One is the grid's top-right cell, the top tier at high effort. The other is the frontier tier that sits above the grid, run at low effort. He picks one, since the probe is a single cell, and marks it in the plan as a quality reference, separate from the cost walk. If the eval budget turns out tight, this run can be dropped.